# Planning note: GitHub features under zero data retention for Claude Code

This note is for administrators whose Claude organization has zero data retention (ZDR) enabled for Claude Code and who are deciding which GitHub-related features they can roll out.

**The constraint.** Linking the Claude GitHub App to a Claude organization requires Anthropic to keep a stored record of that organization's GitHub connection. Storing that connection is something ZDR doesn't permit. The limit comes from the ZDR setting itself, so it is not a GitHub permissions issue.

**What the constraint rules out.**

| Feature | Status with ZDR enabled for Claude Code |
|---|---|
| Linking the Claude GitHub App to the Claude organization | Not possible |
| Contribution metrics in Claude Code analytics | Not available |

Both rows share one cause. Contribution metrics are withheld from ZDR organizations for the same reason that linking is blocked: the GitHub connection can't be stored.

**Effect on a rollout plan.** A plan that includes organization-level GitHub linking, or that reports on contribution metrics from Claude Code analytics, can't be carried out while the ZDR restriction applies. Work done on the GitHub side does not unblock either item.

**Who to involve.** An organization that needs GitHub linking should raise it with its Anthropic account team. The subject of that conversation is the organization's ZDR configuration, because that is where the restriction originates.